# Design note: connector calls that wait for a person in Claude Desktop

Two October 2026 releases of Claude Desktop settled which MCP tool calls need an approval and what happens when nobody is there to give one.

## A prompt that policy cannot remove

In third-party (3P) deployments, v4.29.0 (2026-10-27) changed `managedMcpServers` entries with `server: "github"`. The tool `pull_request_review_write` began asking before every call, and that covers comment-only reviews and thread resolves too. The entry's `toolPolicy` works in one direction for this tool: allowing it does not skip the prompt, while blocking it still takes effect. Where Claude Desktop cannot show a prompt, it refuses the call.

## Prompts that are on by default

The same release moved the built-in GitHub connector to github-mcp-server v2.0.2, again for third-party deployments. The new tools that make changes ask before every call by default:

- `update_issue_comment`
- `create_repository_ruleset`
- `custom_properties_write`
- `assign_copilot_to_issue_with_intent`

The last three belong to toolsets that are off by default.

## Prompts that the server requests

An MCP server can mark a tool as needing a person. In v3.6556.1 (2026-10-22), Cowork started asking about such tools only on the in-app card. Their notifications therefore carry no Allow button. A scheduled Cowork task that reaches one of these tools goes on without that call.

For anyone automating work, the two unattended cases read differently. A `pull_request_review_write` call with no way to prompt is refused, and a scheduled Cowork task continues with the person-marked call left unmade.